**`prefix_mismatch_behavior: "error"` after a compaction**

Setting `prefix_mismatch_behavior` to `"error"` still caught edits made after a compaction in Anthropic's November 9, 2026 test. On Claude Opus 5.5 and Claude Fable 5.2 (Claude API, Messages API, adaptive thinking, `high` effort, no caching), a request of about 55,700 tokens passed a 50,000-token compaction trigger. Its reply held a compaction block and then a thinking block. Returning that reply with one new user turn succeeded. The same request got a 400 error once a tool was added to `tools` or the system prompt was reworded. One compacted conversation per model counted.